# Questions and answers about the Google Drive connector in Claude

**Why does my conversation have no Permission mode setting?**
If your message box shows **Chat** and **Cowork** and you started the conversation in **Chat**, the setting isn't offered. In that case Claude goes by the Google Drive connector's **Tool permissions**, which you reach by selecting **Google Drive** at claude.ai/customize/connectors/yours.

**I chose Always allow. Why is Claude still asking?**
On Team and Enterprise plans, Claude can still ask before making a change, both at **Always allow** and in **Auto** mode. Those plans also let an Owner or Primary Owner limit which approval choices you have.

**How do I get Claude to edit a Google Doc, Sheet, or Slides file?**
Editing uses different connectors. Open the Connectors directory at claude.ai/customize/connectors and connect Google Docs, Google Sheets, or Google Slides, whichever matches the file.

**What does Reconnect on the Google Drive row mean?**
Claude has lost access to your Google account. Selecting **Reconnect** and signing in again is the fix.

**The reconnection error keeps returning. What next?**
Select **Disconnect**, then connect Google Drive again.

**Are Disconnect and Remove the same thing?**
No. **Disconnect**, found on the connector's page or in its three-dot menu, signs Claude out of Google, and connecting Google Drive again signs it back in. **Remove** is in the three-dot menu and takes the connector off your account.